Participant video already works in Carlos's remote-assistance app, so when a customer shares a screen he assumes he can ask the user object for a share canvas in the same way.

The Zoom plugin's Windows guide for the Zoom Video SDK (anthropics/knowledge-work-plugins) marks this point as critical: share subscription uses the `IZoomVideoSDKShareAction*` received in a callback, not `user->GetShareCanvas()`. The callback is `onUserShareStatusChanged(pShareHelper, pUser, pShareAction)` on `IZoomVideoSDKDelegate`, and the share action it delivers is the object that leads to the share's canvas.

The pattern is to check whether the share has started and, if so, subscribe from inside the callback:

```cpp
void onUserShareStatusChanged(..., IZoomVideoSDKShareAction* action) {
    if (action->getShareStatus() == ZoomVideoSDKShareStatus_Start) {
        action->getShareCanvas()->subscribeWithView(hwnd, aspect);
    }
}
```